A communications assistant at a regional theatre must announce the autumn season on several social networks. Writing each post and remembering when to send it takes most of his week.

Helena by Enrich Labs, an AI marketing agent reached through a plugin in the Claude marketplace, handles three steps of social media work: it drafts posts, schedules them and publishes them. The networks named in its listing are Instagram, TikTok, LinkedIn, X and Facebook.

From a single chat he can ask for drafts announcing each play, have them scheduled across the month, and have them published, using the integrations already connected to the theatre's Enrich Labs account. One limit affects his plan: the connector does not provide AI image, video or audio generation, so generated visuals or clips cannot come from it.